`networking` is the part of a Claude Managed Agents (beta) cloud environment's configuration that controls which hosts the sandbox can reach. Set its type to `limited` and put only the hosts the agent needs in `allowed_hosts` (`allowedHosts` in Java and PHP, `AllowedHosts` in C# and Go). Include it in every create request, since a request that omits it might get `unrestricted`. In the Python SDK, this value goes in the `config` argument of `client.beta.environments.create`:

```python
config = {
    "type": "cloud",
    "networking": {"type": "limited", "allowed_hosts": ["help.example.com"]},
}
```